**Human control in the speed-to-lead skill**

Speed-to-lead is a skill in Anthropic's Small Business plugin, published in the GitHub repository anthropics/knowledge-work-plugins. It drafts replies to inbound inquiries from prospects. The skill includes a gotchas reference, a list of failure modes that cost real leads or real reputation. That list exists because the skill acts fast and unattended, so its mistakes reach people before anyone can catch them.

Several entries concern who decides that a message goes out. The skill has no auto-send mode. An owner who has approved thirty drafts without edits may reasonably say "just send them from now on," but that sentence does not create such a mode. According to the gotchas file, a reply in the owner's name remains the owner's decision, and the one time a draft is wrong is the one time the owner needed to see it.

When an owner asks to skip approval, the skill directs Claude to state in one line what it can do instead and to keep presenting the batch of drafts. Speed is meant to come from batch approval in the digest, the summary where the owner reviews inquiries and drafts, and not from sending unseen.

Unusual volume has its own stop rule. A broken web form or a bot can produce dozens of submissions, so volume anomalies always stop and ask the owner, in every mode. The file warns that a burst of replies from the owner's domain, 32 in one hour in its example, destroys the owner's sending reputation and hurts their real customer mail for months afterward.